**Q: I assumed you post the prompt and then subscribe. Is that backwards here?**

I've built plenty of request-then-listen clients. For a Claude Managed Agents session with custom tools, my TypeScript code sends the `user.message` and afterwards connects to the event stream. A teammate says to swap them.

**A:** Swap them. A hand-written streaming loop for custom tools is stream-first: open the stream, send the message while the stream is live, and then consume events with `for await`.

```typescript
const stream = await client.beta.sessions.events.stream(session.id);
await client.beta.sessions.events.send(session.id, {
  events: [{ type: "user.message", content: [{ type: "text", text: "Run the tests." }] }],
});

for await (const event of stream) {
  console.log(event.type);
}
```

A stream can also fail, or end without an error before the turn is over, so reconnect until you read the status that ends the turn.